Getting Claude's parsed message and the raw HTTP `Response` from one call is possible in the Anthropic TypeScript SDK. The SDK reads the body, parses it, and then returns both pieces together. It skips that reading for `stream: true` requests and file downloads, handing you the unread stream or `Response` as `data` instead. The method with this behavior is `.withResponse()`.

```typescript
const client = new Anthropic();

const { data: message, response: raw } = await client.messages
  .create({
    max_tokens: 300,
    messages: [{ role: "user", content: "Suggest a project name" }],
    model: "claude-opus-5-6"
  })
  .withResponse();
console.log(message.content, raw.statusText);
```